The owner of a four-person app studio pays for a Team plan and watches usage closely. She has heard that having an automated check review every action of the coding assistant uses extra tokens, and she wants to know whether her team pays for them.

The check in question is the classifier behind Claude Code's auto mode, which reviews each tool call instead of prompting the user. It does use a small number of extra tokens per tool call. Anthropic announced, however, that effective August 7, 2026, it was no longer charging Claude Code users on Pro, Max, Ultra, and Team plans for that classifier overhead. Her studio's Team plan is on that list, so from that date the classifier's tokens were not charged to her developers.